**Adequacy decisions**

Adequacy decisions are one of two mechanisms Anthropic uses to protect consumer Claude users' data when it is transferred outside the European Economic Area (EEA) or the UK. They cover transfers to countries that the European Commission recognizes as having adequate data protection standards. The users concerned are those on plans such as Claude Free, Pro and Max, including when those accounts use Claude Code. Standard Contractual Clauses are the other mechanism.